`ANTHROPIC_API_KEY` holds the Enterprise Admin API key when you manage a Claude Tag Bundle's plugins through the beta Claude Tag API (Claude Enterprise only). A Bundle loads plugins into Claude's Slack sessions. The key needs `read:claude_tag` to read a Bundle's plugins, `write:claude_tag` to change them, and `read:plugins` to find your organization's plugin IDs. You also need to meet the Claude Tag API prerequisites and know the Bundle's ID, which begins with `capp_`.